A research associate wants to buy shares in her personal account and needs to know whether the firm allows it. She types her question to the firm's assistant: "Can I trade this?"

In the trade pre-clearance workflow that Anthropic's guide "The AI investment firm" describes, the question goes to Claude, but Claude does not decide it. The firm's pre-clearance system checks the restricted list and the holding-period rules, and that system makes the decision. Claude's part is to relay the outcome to the employee and to log the exchange. The yes or no the associate receives therefore comes from the firm's own system, with Claude passing it along and keeping the record of what was asked and answered.